**Q: How do I see what a Claude Code background session printed lately?**

Use `claude logs` with the session's ID. It writes recent output from that background session to your terminal:

```bash
claude logs 7c5dcf5d
```

The command's form is `claude logs <id|name>`, so you can also identify the session by name, and part of the name is enough. That name matching needs Claude Code v2.1.290 or later. On an earlier version, pass the ID, as in the example above.